To keep spending down, a platform engineer ran a sprawling multi-step refactor on the cheaper option and watched it go through attempt after attempt.

On work like this, the cheaper price per token (the pieces of text a model generates) may not mean a cheaper task. Lydia Hallie's July 7, 2026 article on Claude Code explains that on harder, multi-step work a smaller Claude model has to grind toward the limit of its ability, burning iterations. A larger model reaches the same quality bar in fewer steps. On tasks that genuinely stretch the smaller model, the larger one's total cost per task can therefore come out lower, even though each token costs more.

Hallie calls a second point more important: the larger model can accomplish tasks the smaller one cannot, even at the highest effort settings, which make Claude work hardest and longest.